**Welcome note to a new teammate: calling structured outputs by hand**

Hi, and welcome. We use Claude structured outputs, where a JSON schema in the request fixes the shape of the reply. You will often test schemas from a terminal, so here is how.

The `ant` CLI is the least typing. `ant messages create` reads the Messages API request body as YAML from a heredoc:

```bash
ant messages create <<'YAML'
model: claude-opus-5-6
max_tokens: 1024
messages:
  - role: user
    content: "Extract: John Smith wants a demo next Tuesday."
output_config:
  format:
    type: json_schema
    schema:
      type: object
      properties:
        name: {type: string}
        demo_requested: {type: boolean}
      required: [name, demo_requested]
      additionalProperties: false
YAML
```

Learn that nesting once. `output_config` holds `format`, and `format` holds `type` (set to `json_schema`) plus `schema`. A cURL body and a Python SDK call use the identical structure.

The result is in the response's text content block. For the command above, expect something like `{"name": "John Smith", "demo_requested": true}` there, and cURL delivers it in the same place.

If you use cURL, post to `https://api.anthropic.com/v1/messages` with the headers `content-type: application/json` and `anthropic-version: 2026-10-21`, and pick the credential that matches who is calling:

- **You, signed in to the CLI:** `Authorization: Bearer $(ant auth print-credentials --access-token)`.
- **A workload, such as a CI job:** a token from Workload Identity Federation.
- **A holder of a Developer API key:** the key, sent instead of the token.